GPL and AGPL, the strong copyleft licenses, create obligations that need legal review before a product ships, according to the Legal Builder Hub's setup skill. Users who embed community skills in something they ship therefore get neither by default, and including them requires editing `allowlist.yaml` deliberately. Their license list is the same one used for Personal, and the file begins with the comment `## License review required before shipping — anything not on this list needs legal sign-off.` This is how the `cold-start-interview` skill of `legal-builder-hub` handles the Product-embedding deployment context.